Before signing off on a system design, a solutions architect at a retail company needs an answer to one question: if her developers reach their AI coding tool through Google's cloud platform, which of its features can they count on? A wrong guess would be built into the plan. Anthropic's claude.com site hosts an on-demand technical webinar that takes up this question, titled "Ship Code Faster with Claude Code on Vertex AI". One of its stated learning goals is clarity on feature availability between Claude Code and Vertex AI, with the purpose given as "so you can make architecture decisions without ambiguity". The speakers come from both companies: Ivan Nardini of Google Cloud and Roy Arsan of Anthropic. The architect's next step is to watch the webinar with her draft design open and note what it says about feature availability before she approves anything.